# Questions and answers: `query()` options in the TypeScript Agent SDK

**What separates `agent` from `agents`?**
The plural option programmatically defines subagents as a record of names to `AgentDefinition` values. The singular one names the agent that runs the main thread, which has to exist in `agents` or in settings.

**Why is a foreground subagent's text missing from my message stream?**
Claude Code omits the text and thinking blocks of a foreground subagent unless `forwardSubagentText` is `true`, and the default is `false`. Once enabled, those blocks are forwarded as assistant and user messages carrying `parent_tool_use_id`, ready for a nested transcript.

**How do I control how hard Claude works on a response?**
Set `effort` to `'low'`, `'medium'`, `'high'`, `'xhigh'` or `'max'`. It is `undefined` by default, and it works together with adaptive thinking to guide thinking depth.

**Can I name a backup for when the primary model fails?**
Yes, `fallbackModel` does that. Its type is `string`, so several models are written as one comma-separated list rather than as an array.

**Do I have to choose a JavaScript runtime?**
No. The runtime is auto-detected, although `executable` can fix it to `'bun'`, `'deno'` or `'node'`, and `executableArgs` passes arguments to it.

**How is a running operation cancelled?**
Supply your own `AbortController` in the `abortController` option.

**Where do beta features and event callbacks go?**
Beta features are enabled through `betas`, and hook callbacks for events are registered through `hooks`.